**Rate limits and missing resources in Zoom API calls**

Sending too many requests per second or per day exceeds a Zoom REST API rate limit. The partner-built Zoom plugin in Anthropic's knowledge-work-plugins repository recommends throttling requests and using exponential backoff, meaning progressively longer waits between retries, and its `common-errors.md` file identifies the status as `429 Too Many Requests`. A different problem arises when the userId or meetingId is invalid, or when the `me` keyword used in user paths is applied wrongly. Verifying the ID and reviewing the `me` rules addresses that one, reported as `404 Not Found`.